An online music teacher's nephew is building her a small page where pupils can test their sound before class. He has a microphone ID and a speaker ID and cannot remember which goes first in the call.

The answer is in the Diagnostic Page Pattern example from the probe-sdk skill of the Zoom plugin, which Anthropic's knowledge-work-plugins repository carries as a partner-built plugin. It tests audio with the Zoom Probe SDK method `diagnoseAudio` on a `Prober` instance named `prober`. The microphone settings are the first argument, the speaker settings are the second, and the number 5000 is the third. Both settings objects set `video: false`.

```javascript
const audioResult = await prober.diagnoseAudio(
  { audio: { deviceId: micId }, video: false },
  { audio: { deviceId: speakerId }, video: false },
  5000
);
```

In the example, `micId` and `speakerId` come from the device list fetched earlier.